**Tool use on the Claude API: who supplies what**

Tool use divides the work between developer and model. The developer defines each external tool or function with a JSON schema. The feature then allows a response to consist of instructions for calling one of those tools, parameters included, in place of plain text when a call is appropriate. The schemas are what the model works from in determining when a tool should be used and how. Java applications reach tool use through the Anthropic Java SDK.